**Q: Code-modernization plugin on COBOL. Results?**

Anthropic's Claude Code plugin was tried on AWS CardDemo (COBOL, CICS, JCL) as a rewrite in Java, one job at a time. It produced 35 business rules, 8 of them critical, and a five-phase plan, then rewrote the monthly interest job in Java 21, ending with 213 tests.

Five independent checks in a row compared the rewrite with the real COBOL program, built locally. Each found something the tests had missed, such as a blank field that halted the job, a non-numeric account key and a negative zero. The last check tried fifteen more inputs with malformed records and found seven more differences, so the run ended with the verdict NOT PROVEN.